**Error or skip: two outcomes for an unsupported backup model**

What happens when a backup model lacks async tool support depends on how server-side fallback was configured. Take a Claude Messages API request that includes the wait tool, a running result, or a late result of an async call. Naming such a model yourself gets the request rejected with a 400 error. Leaving the choice to the API means the model is passed over, although the refusal remains if its category has no remaining fallback model. The first case is a model list in `fallbacks`; the second is `fallbacks: "default"`.